Clean output with no added explanation, header or footer is the requirement placed on a prompt that answers AWS-related requests. A user describes a task, and what comes back from Claude should be only Python code, a JSON configuration file or a regular expression. This AWS code prompt, with its three permitted formats, is the one that Claude Academy's "Claude with Google Cloud's Vertex AI" course uses as its worked example when building a prompt evaluation workflow.